**Q: Isn't the prompt cache shared across Claude models in my account? I expected a retry on a second model to hit it.**

It isn't shared. Each Claude model maintains a prompt cache of its own. When a Messages API request is refused and you resend it to another model, that model has none of your conversation cached, so the retry writes the conversation into its cache. Cache writes are priced above cache reads, which means you pay to cache the same content twice.

Fallback credit, a beta feature enabled with `fallback-credit-2026-07-01`, targets exactly this cost. The refusal returns a token, and when the retry sends it, the part of the prompt that the first model read from its cache is billed at the read price rather than the write price.